**My export ends the day before a machine failed, but the trend leading up to it is pretty telling. Can the Claude for Manufacturing plugin just treat that as data on the failure?**

It is told not to. The shared file `absent-is-not-zero.md` in Anthropic's Claude for Manufacturing plugin states that "A window that does not cover the event is not evidence about the event." A window here is the span of dates or times that a data source covers. If the failure falls outside that span, the plugin's skills are instructed not to reason from the adjacent data as if it were the event itself. Your export describes the days before the failure; under this rule it is not evidence about the failure itself.